**Reading the cost line in the Agent SDK workshop**

```
[done — 3 turn(s), $0.0234]
```

Output in this form appears after each turn and shows what a run with the Claude Agent SDK for Python has cost in Anthropic's Agent SDK workshop. As a rough guide, staying on `claude-sonnet-4-6` keeps the total under $0.10, and switching to `claude-opus-4-6` raises it to about $0.30–0.50. Those estimates assume default settings and cover the workshop's four-stage guided demo.